**Do checks run before or after my driver acts?**

*Experienced with tool loops, new to the SDK browser toolset. If Claude calls `navigate` on a URL my policy rejects, has the driver already loaded the page by then?*

No, the checks come first. With the browser and computer toolsets in Anthropic's Python and TypeScript SDKs (beta), a tool call from Claude moves through three steps:

1. The SDK runs the checks you configured, such as a URL policy for `navigate` or an approval callback.
2. A call that passes is sent to your driver, the code that operates the browser or desktop.
3. The SDK builds the `tool_result` from what the driver returns.

A `navigate` call that fails your URL policy therefore isn't forwarded to the driver. The checks are ones you configure yourself, so set up the policy or callback you want applied.